Opus 5 reached the Anthropic API, Claude Platform on AWS, Amazon Bedrock, and Google Cloud's Agent Platform together as Claude Code's Opus alias target in v2.1.219. Opus 4.8 had rolled out in two steps: the Anthropic API got it in v2.1.154, and the other three providers in v2.1.207. Releases older than v2.1.154 gave Opus 4.6 on Bedrock and Agent Platform and Opus 4.7 on Claude Platform on AWS. All of these were resolutions of the `opus` alias.